**Example of a busy/idle indicator with a tool-call count in a Claude Code mod?**

**Answer:** Use two JavaScript hooks. One counts `tool.call` events and asks for a redraw with `$.ui.invalidate`. The other draws in `BesidePrompt`, the render site at the bottom right of the terminal, choosing `busy` or `idle` from `e.props.isWorking`. When the status is wider than `e.props.maxColumns`, the hook passes the event on.

```javascript
let calls = 0

on('tool.call', async ($, e, next) => {
  calls += 1
  $.ui.invalidate('ui.render')
  return next(e)
})

on('ui.render', { component: 'BesidePrompt' }, async ($, e, next) => {
  const { Text } = $.ui.resolve(e)
  const status = (e.props.isWorking ? 'busy ' : 'idle ') + calls
  if (status.length > e.props.maxColumns) return next(e)
  return Text({ children: [status] })
})
```

`BesidePrompt` needs Claude Code v2.1.331 or later and, in the terminal, fullscreen rendering, which `/tui fullscreen` turns on.